**Claude API direct: what can OpenTelemetry trace?**

*Calling the Claude API directly. OTel for plain message calls only, or agent sessions too?*

Both. On the Claude API, OpenTelemetry (OTel) tracing is available for the Messages API and for Managed Agents, and in each case it covers all models. A trace is the full record of one request through your system, made up of spans that each represent one step. For Managed Agents, a session gets a span for each Sessions API request and a turn span for each agent turn. You can set up SDK tracing, API tracing, or both, and setting up both puts a request's SDK spans and API spans in one trace.